**Making a tool available on a Claude API request**

Anthropic's Python support chatbot tells Claude about its quoting tool by attaching the definition to the API call that carries the conversation:

```python
response = self.anthropic.messages.create(
    model=MODEL,
    system=IDENTITY,
    max_tokens=max_tokens,
    messages=messages,
    tools=TOOLS,
)
```

Here `IDENTITY` is the system prompt. The model name and the definitions both come from `config.py`, where `MODEL = "claude-opus-5-6"`. Even with a single tool, the value handed over is a list: one dictionary giving the `name` `"get_quote"`, a `description` and an `input_schema`, stored under the constant `TOOLS`.